**Decision guide: does Ceviche MCP fit the task?**

Ceviche MCP connects Claude to a team's books in Ceviche, the finance operations platform for venture funds and fund administrators. Whether it suits a task depends on what the task does to the books and on whose account is in use.

**The task is to get an answer from the books.** This is the purpose of Ceviche MCP. It grants Claude read-only access so that, in the words of Ceviche's listing, "a CFO or finance lead can ask questions in plain language and get answers with exact numbers and links back to the records."

**The task needs a figure for the whole team.** Ceviche MCP can return totals, counts and averages across the whole team's books. Ceviche states that it computes these figures itself and that they are not estimated.

**The task is to create, change, approve or pay something.** Ceviche MCP does not fit. Every one of its tools is read-only, and through it Claude cannot take any of those four actions. A finance lead can learn about a pending bill this way, but the approval and the payment cannot come from Claude.

**The task concerns records that the user cannot see in Ceviche.** Ceviche MCP does not widen anyone's view. Users sign in with their Ceviche account, and the listing says that Claude sees exactly what the signed-in person can see in Ceviche, and nothing more.